**Using a model that is newer than your Claude Code version**

A model newer than the Claude Code version you run can trigger a warning that the model isn't recognized and that a context window has been assumed for it. In this case, start by updating the tool itself. Should Claude Code know the ID after the update, you have nothing else to configure. The shell command that performs the update is:

```bash
claude update
```